**Q: I keep seeing "plugin directory submission" in the list of Claude compliance activity types. Is that someone installing a plugin?**

No. A plugin directory submission is a request to list a plugin in the public plugin directory, so it concerns publishing a listing, not installing anything. The Claude Compliance API's activity feed, `GET /v1/compliance/activities`, records these requests on the API platform with three types:

- `platform_plugin_directory_submission_created`
- `platform_plugin_directory_submission_updated`
- `platform_plugin_directory_submission_deleted`

Pass any of them in `activity_types[]` to see submissions being made, changed or deleted. An org admin changing a plugin's installation preference is a different event, recorded as `plugin_installation_preference_updated`.